Irreversible setting changes can come with the step of obtaining access for your organization, so weigh it before starting. That access is one thing needed ahead of setting up the beta Enterprise Frontier Safeguards on Claude Models on Google Cloud (Anthropic managed). You must also hold `roles/claude.admin` on the relevant Google Cloud project. Teams that supply their own encryption key additionally need customer-managed keys enabled at the organization level.